Months ago, Oleg set his university department's plugin catalog to `"auto_install"`, saw that nothing installed, and left it that way. Now he is preparing an update of Claude Desktop on 3P to 19.9903.0 and should look at that entry again.

Before 19.9903.0, certain `"auto_install"` or `"required"` marketplace entries behaved as `"available"` until they had a pin, a setting that fixes the version devices get. These were a Git entry with no credential or a `url` entry on the organization's own server, and a `github` entry with no `ref` for one of Anthropic's four pin-optional marketplaces. An unpinned entry of these kinds starts to install its plugins when a device updates.

To keep the plugins optional, Oleg sets `installationPreference` to `"available"` before devices update. To install one version only, he sets the pin: a full commit SHA in `ref`, or `manifestSha256` for a `url` entry.